Whether several Claude Security projects may cover the same code is decided by the organization's "Overlapping projects" setting, which is off by default. If the organization has not set it, the Claude Compliance API shows null: in `previous_value` for the state immediately before a change, or in `current_value` for the state immediately after. `GET /v1/compliance/activities` lists such changes under a `ClaudeOrganizationSettingsUpdated` activity, as an `updates` entry of type `claude_security_overlapping_projects_enabled`.